`betas` is an optional List of String argument on `anthropic_beta_memory_store`, the Anthropic Terraform provider's memory store resource. Its values are sent in the `anthropic-beta` header, in addition to `agent-memory-2026-07-22`, which is always sent, and the provider's own `betas`. A change to this list alone updates the resource in place. If the API stops accepting one of the values, correct the list and then run:

```shell
terraform apply -refresh=false
```